**The added-host shortcut in an MCP tunnel correction**

The added-host shortcut covers a Claude Enterprise MCP tunnel on Docker Compose with a setup-issued server certificate, when only a host added from the first host carries the wrong domain or ID. Leave `data/tunnel-domain` alone and don't run setup. On the affected host, correct `.env`, and store a connect token if the ID is new. Then copy the first host's certificate to that one host. The copy is the action that applies the change.